**`CLAUDE_CODE_EFFORT_LEVEL`**

`CLAUDE_CODE_EFFORT_LEVEL` is the environment variable that sets Claude Code's effort level, the control for how much the model reasons. Give it a level name to use that level. Give it `auto` or `unset` and Claude Code sends no effort level at all. The variable comes first in the order Claude Code uses to resolve effort, and it does not accept `ultracode`.

```bash
export CLAUDE_CODE_EFFORT_LEVEL=high
```